Before a board meeting, a CFO asks the legal team where the planned office abroad stands. Has a hiring structure been picked, has a local law firm been retained, and has anyone raised the tax exposure?

The expansion tracker answers all three at a glance. It is a YAML file written by the international-expansion skill in the employment-legal plugin of Anthropic's claude-for-legal repository, and five of its fields record the project's state:

```yaml
strategic_commitment: [testing / long-term]
eor_or_entity: [EOR / entity / undecided]
outside_counsel_engaged: [true / false]
pe_risk_flagged: [true / false]
last_updated: [ISO date]
```

EOR stands for employer of record, and "undecided" is a valid value for that field. PE in `pe_risk_flagged` means permanent establishment. The CFO can also check `last_updated` to see how current the picture is, and `strategic_commitment` to see whether the move is testing or long-term.